Claude Code is an agentic terminal coding tool that integrates with a development environment. Anthropic's article "Optimize code performance quickly" (October 6, 2025) says it analyzes project-wide performance patterns and directly implements optimizations across multiple files. The article installs it with npm:

```
npm install -g @anthropic-ai/claude-code
```

It is then launched in the project with this command:

```
claude
```